A new grant writer at a land trust signs up for Claude with her work address and is prompted to join the trust's organization, although nobody sent her an invitation. The administrator wants to know why, and whether it affects the budget.

This is organization discovery, available on Claude Team and Enterprise plans. It prompts staff on the organization's email domain to join the organization when they sign up, so they can find the shared account on their own.

It can affect the budget. Organization discovery treats seats the same way invite links do: after the purchased seats are all used, each new joiner can add a paid seat automatically. An email invitation from Organization settings > Members uses one of the seats already purchased, so inviting by email is how the trust stays within its count.